# Code review: an onboarding script for a Console organization

A teammate submitted this call to Create Invite, the Claude API's beta endpoint `POST /v1/organizations/invites`, to onboard a new team lead into a Console organization whose plan uses purchased seats.

```bash
curl https://api.anthropic.com/v1/organizations/invites \
    -H 'Content-Type: application/json' \
    -H 'anthropic-version: 2026-10-21' \
    -H "Authorization: Bearer $ANTHROPIC_API_KEY" \
    -d '{"email": "user@example.com", "role": "admin"}'
```

**Blocking: the role.** The API cannot assign `admin`. Console and API organizations accept four values: `user`, `developer`, `billing` and `claude_code_user`. A valid version changes only the body:

```bash
curl https://api.anthropic.com/v1/organizations/invites \
    -H 'Content-Type: application/json' \
    -H 'anthropic-version: 2026-10-21' \
    -H "Authorization: Bearer $ANTHROPIC_API_KEY" \
    -d '{"email": "user@example.com", "role": "user"}'
```

**Fine as written: the shape.** Both required parameters, `email` and `role`, are present, and the address is in email format. Leaving out `rbac_group_ids` is correct because it is optional. The `anthropic-version` header is optional too, and sending it is allowed.

**On the author's question about picking a seat tier.** No parameter exists for that. Where a plan draws members from a finite pool of purchased seats, the invite consumes one automatically from the lowest tier with availability. With no free seat, the call returns a 400 error and purchases nothing.

**Requested change: error handling.** The script ignores failures. It should read `error.details.error_code`, which can be `already_member`, `invite_already_exists`, `org_member_limit_exceeded`, `email_domain_not_allowed`, `cannot_invite_emails_with_unverified_domains`, `rbac_group_grants_owner_access` or `rbac_group_owner_access_unconfirmed` with status 400, or `sandbox_egress_restricted` with status 403. General HTTP errors can occur as well.